A quoting page for a contract-translation agency adds an optional "summary" line to each order. Its formula was calibrated on Claude Opus 5.5, and the developer is about to switch the call to Claude Opus 5.6. Do the quotes still hold?

The rates in the formula stay as they are. On the Claude API, Opus 5.5 is $4.00 USD per million input tokens and $20.00 USD per million output tokens, and Opus 5.6 carries the same prices.

The token counts in the formula are less certain, because they can differ between the two models. That makes an Opus 5.5 estimate a guide for Opus 5.6 and no more. To refresh the quotes, summarize a few of the agency's contracts with `claude-opus-5-6`, multiply each response's token counts by those rates, and average the results.